**Q: Plain chatbot, no tools at all. I heard that returning Claude's thinking blocks is mandatory on every turn. True?**

Not for your case. The Claude API requires thinking blocks (the parts of a response that carry Claude's thinking) to be stored and sent back during a tool loop. In other turns, such as ordinary chat exchanges, sending them back is recommended but not required.

There is a good reason to follow the recommendation: the models that keep earlier thinking blocks use that reasoning. If you discard the blocks, such a model can't draw on them. And if you add tools to the chatbot later, returning the blocks becomes a requirement during each tool loop.